**Turn three costs nothing on the requested model**

Picture a conversation where `claude-fable-5` refused on turn two and `claude-opus-4-8` answered in its place. On turn three the app again names `claude-fable-5` and sets `fallbacks`. The Claude API can hand that turn straight to `claude-opus-4-8`: `claude-fable-5` doesn't run, isn't billed, and has nothing counted against its rate limits. The shortcut isn't promised on every turn. It is called sticky routing, and it belongs to server-side fallback, which is in beta.